Three files to read should mean three simultaneous tool calls, while a call whose parameters come from an earlier result should wait its turn. Claude's latest models usually batch independent calls unprompted, and stating these rules in the prompt lifts their success rate to about 100 percent. The prompt should also forbid placeholders and guesses for missing parameters. Anthropic's sample of this instruction for maximum parallel efficiency wraps the rules in `<use_parallel_tool_calls>` tags.